A backend developer asks Claude Code to run an integration test that uses a Google Cloud client library and opens a live socket to an internal dashboard. On the company's self-hosted runners, both connections fail.

The sessions go through the self-hosted Agent Proxy (public beta), which doesn't carry these protocols. WebSockets fail through the proxy for every host other than the Anthropic API. gRPC clients fail too. That group includes some Google Cloud client libraries and Claude Code's own `grpc` telemetry export.

For the client library, the remedy is to use its REST transport where one is available. For Claude Code telemetry, setting `OTEL_EXPORTER_OTLP_PROTOCOL` to `http/protobuf` replaces the `grpc` export; the endpoint must then be the collector's HTTP endpoint, with `POST` to it allowed in a Claude Tag bundle that applies. The dashboard's WebSocket will keep failing in these sessions.